To get current web data into Claude, a developer on the Claude Platform uses web search and fetch. A document that should be uploaded and then referenced across multiple conversations is handled by the capability called Files. When the goal is to have responses grounded in source documents, Anthropic's name for the capability is Citations.